The Anthropic Go SDK is typed for the documented Claude API, yet a request body can still carry an undocumented field. You name the field's location with an sjson-syntax path, such as `"some.json.path"`, and supply a value, such as `map[string]string{"my": "object"}`. The request option that takes this pair is `option.WithJSONSet`, so the complete expression passed to the call reads `option.WithJSONSet("some.json.path", map[string]string{"my": "object"})`.